**Q: I'm new to the Agent SDK in TypeScript. I assumed `subkind: "scheduled-trigger"` means a timer went off, but I got one right after clicking Run now on a cloud scheduled task. Is that a bug?**

No, that's expected. On a `task-notification` origin, `scheduled-trigger` marks a cloud scheduled task's stored prompt, delivered because any of the task's triggers fired: its schedule, its API trigger, its GitHub trigger, or **Run now**. A prompt that your application declares as a scheduled run (TypeScript Agent SDK v0.3.280 or later) carries the same value.

Claude Code presents these prompts to the model as the session's assigned task, and it attaches a different notice from the one that other task notifications carry. The `subkind` field itself needs Claude Code v2.1.213 or later.